A circuit breaker is the fallback for a downstream Zoom outage in the High-Volume Meeting Platform pattern of the partner-built Zoom plugin for Claude. A circuit breaker is a guard that stops calls to a failing service while it is open. In this pattern, the breaker opens during the outage, and commands to create meetings stay in the queue.